**For a poll inside a Zoom meeting, which capabilities do I declare, and how do I get other people to join it?**

The sample poll app in the Zoom plugin's In-Meeting Apps guide, part of Anthropic's knowledge-work-plugins repository, declares four capabilities through `zoomSdk.config()`: `shareApp`, `getMeetingContext`, `getMeetingParticipants` and `sendAppInvitation`. To bring other participants in, it calls `zoomSdk.sendAppInvitation()` with `action` set to `'open'` and a message for the invitation.

```javascript
import zoomSdk from '@zoom/appssdk';

await zoomSdk.config({
  capabilities: [
    'shareApp',
    'getMeetingContext',
    'getMeetingParticipants',
    'sendAppInvitation'
  ]
});

async function inviteParticipants() {
  await zoomSdk.sendAppInvitation({
    action: 'open',
    message: 'Join the poll!'
  });
}
```